`type` and `memory_store_id` are the required fields of a memory store entry in the `resources[]` array of a Claude Managed Agents session. The first is the literal string `"memory_store"`, and the second is the store's ID, which begins with `memstore_`. A memory store (public beta) is a set of text documents that persists across sessions. Its entry shares the array with `file` and `github_repository` resources. Self-hosted environments are the exception: they accept `memory_store` and no other resource type. A minimal entry in Python:

```python
{"type": "memory_store", "memory_store_id": store.id}
```